**Do the shell and the agent loop share the same limits?**

*Drawing an architecture diagram in words for my team. Which box holds `bash`, which holds the loop, and what constrains each?*

Claude Managed Agents (beta) puts them in separate places. `bash` and the file tools run in the sandbox, where environment networking, the tool set, and permission policies limit them. The agent loop stays outside the sandbox by design and runs on Anthropic's servers, limited by the tool set, permission policies, and budget that you set.

Two limits therefore appear for both boxes: the tool set and permission policies. Environment networking is listed for the sandbox tools, and the budget is listed for the loop.